Python appears in only one place in this equity research system, namely inside the agents' sandbox, where `edgartools` runs to read SEC filings. The application itself uses Next.js and TypeScript. The system in question is The Research Desk, an app built during a Code with Claude workshop on Claude Managed Agents and published in the GitHub repository anthropics/cwc-workshops.